A publisher's internal tool checks long technical manuals for contradictions. The developer wrote a splitter that cuts each manual into small pieces, and it keeps missing conflicts between distant chapters. He wants to know how much text fits in one request.

On Claude Fable 5.2 and Claude Mythos 5.2, the context window (the amount of text, measured in tokens, that the model works with at once) is 1M tokens. That figure is the default and also the maximum. Output can run up to 128k tokens, which sets the ceiling for the report that comes back.

To judge whether a manual fits, he needs counts that match the model. Both Claude Fable 5.2 and Claude Mythos 5.2 use the tokenizer introduced with Claude Opus 4.7, so sizes should be measured with that tokenizer. A manual that fits in the window no longer needs the splitter.